**Conda or built-in R failing in Claude Science on Windows**

If Conda packages or the R built into Claude Science won't run on a Windows PC, the likely reason is that code is running directly on Windows, where neither is supported yet. Git, Node.js scripts, software that depends on a license server, and software installed in the user folder can also fail in that mode. When the PC is unable to run the virtual machine, the fix for Conda and built-in R is to connect a different machine. Otherwise, turn off **Run directly on this PC**.